**ClickHouse plugin for Claude Code: queries and schemas only, nothing on the ops or cost side?**

No, it reaches into operations and cost as well. Beyond browsing table schemas and running read-only SQL, the ClickHouse Claude Code plugin lets you monitor service backups, review billing costs and inspect ClickPipe configurations for your ClickHouse Cloud setup. Each of these three tasks is handled through natural conversation with Claude. For example, you could ask Claude about the backups for one of your services, then ask it to go over your billing costs, and then have it show how a ClickPipe is configured.